Nadia has just begun adding Claude-account registration to her property-management connector. She registered a new app this morning and asked a friend to try logging in, but the friend couldn't get through.

That result is expected. Setting up signing in with Claude, in beta for remote connectors with a Verified listing, begins in the Claude Console under **OAuth apps**. There a developer creates a sign-in app, or opens the one that the product already uses, and then sets it up for the connector. A new app starts in testing, where only its test users can sign in. Nadia's friend isn't a test user, so the sign-in isn't open to him. Any Claude user can sign in once she publishes the app, which is a later step that Anthropic reviews.